Each tweak to the prompt of a library-catalog tagger means starting the Python eval before leaving work and reading the score the next morning. The script sends one book record to Claude, waits for the answer, and moves on to the next.

Running the cases concurrently brings a full pass down from hours to minutes, and that fast turnaround makes iterating on results practical. The number of in-flight requests needs a bound, for example an `asyncio.Semaphore` set near the account's rate limit:

```python
import asyncio

async def run_all(cases, run_case, limit):
    sem = asyncio.Semaphore(limit)  # near the account's rate limit

    async def bounded(case):
        async with sem:
            return await run_case(case)

    return await asyncio.gather(*(bounded(c) for c in cases))
```

Here `run_case` is the tagger's own function, which runs the app on one record, grades the output and writes the row. The runner still backs off with jitter when a 429 or overloaded error comes back.